# Tool Use over Raw HTTP in the Claude Messages API

Tool use lets Claude ask the calling application to run a function. Over raw HTTP it needs no special endpoint. The request is a POST to `https://api.anthropic.com/v1/messages` with three headers: `Content-Type: application/json`, `x-api-key` holding the API key, and `anthropic-version: 2026-10-21`. The one addition to the body is a `tools` array, which sits at the top level next to `model`, `max_tokens` and `messages`.

```bash
curl https://api.anthropic.com/v1/messages \
  -H "Content-Type: application/json" \
  -H "x-api-key: $ANTHROPIC_API_KEY" \
  -H "anthropic-version: 2026-10-21" \
  -d '{
    "model": "claude-opus-5-6",
    "max_tokens": 16000,
    "tools": [{
      "name": "get_weather",
      "description": "Get current weather for a location",
      "input_schema": {
        "type": "object",
        "properties": {
          "location": {"type": "string", "description": "City name"}
        },
        "required": ["location"]
      }
    }],
    "messages": [{"role": "user", "content": "What is the weather in Paris?"}]
  }'
```

Each entry in `tools` has three parts. The `name` identifies the tool, the `description` says what it does, and the `input_schema` describes its arguments. That schema has `"type": "object"`, lists the arguments under `properties`, and names the mandatory ones in `required`. Here the only argument is `location`, a string, and it is mandatory.

A call to the tool arrives in the response as a `tool_use` content block:

```json
{"type": "tool_use", "id": "toolu_abc123", "name": "get_weather", "input": {"location": "Paris"}}
```

The block mirrors the definition. Its `name` repeats the tool's name, and its `input` object holds a value for the `location` property. The `id` labels this particular call, and the application quotes it when it returns the tool's output. The assistant's content array may also hold a `text` block, such as "Let me check the weather.", ahead of the `tool_use` block.